To control how a new Claude skill behaves, state the rules in the message that asks Claude to create it. Five things can go there: what to call it, which details to request from the user, which files to build from, what to do about open items, citations and assumptions, and which actions are off limits. A skill is a saved set of instructions for one task. The first-week-plan example from Claude Academy's HR tutorial covers all five, from collecting a hire's start date to ruling out invitations and messages.